**A ticket-tagging job that costs more than it should**

Sorting support tickets into categories is simple work, yet a pipeline on Claude Fable 5.1 may spend more time and money on it than the task deserves. The team can rerun its evals at lower settings and keep the cheapest one whose quality stays acceptable. If Claude Fable 5 was already good enough for the job, `medium` is a natural candidate, since it gives roughly those results for less, and `low` is the next level down. The control being turned here is effort.